**Claude Design, Claude Slides, and Claude Docs in HIPAA-ready organizations**

Claude Design, Claude Slides, and Claude Docs are beta products that are not available yet for HIPAA-ready Claude Enterprise organizations. This status differs from that of features such as Skills, which can be used without coverage under Anthropic's Business Associate Agreement (BAA). All three betas are excluded from the BAA and also cannot be used yet in those organizations.